Loyalty numbers are "added automatically to every reservation," says the Claude marketplace listing for one business travel plugin, which presents this as a standing feature of its bookings. The plugin's published list of tools includes a pair named for loyalty programs, `read_loyalty_programs` and `write_loyalty_program`. Both tools, and the claim about automatic loyalty numbers, belong to Otto Travel.